A changed function or branch that has yielded one fault gets searched again, this time for a second fault that differs from the first. That is the rule given to an agent revisiting its pull request review in the pr-review-crew quickstart, which Anthropic publishes in the GitHub repository anthropics/claude-quickstarts. The rule covers each changed function or branch in the pull request and comes from the prompt file `prompts/again.md`.